**When several organizations sit under one Claude Enterprise parent, do they pool API keys and get a single bill?**

They don't. A Claude Enterprise parent organization can have many linked organizations, both claude.ai and Claude Console ones, and what they have in common is the identity layer.

Shared across the linked organizations: identity, SSO (single sign-on), and SCIM (user provisioning).

Kept separately by each organization: billing, members, projects, and API keys.

A production organization and a staging organization can therefore use the same sign-on while holding different keys, member lists, and bills. The parent itself centralizes identity and carries no workloads, and it doesn't appear in Claude Console.